The host of a small-business interview show feels that his episodes start cold, with silence and then a voice. He would like a musical opening that does not drown out his first sentence, plus an occasional sound cue between segments. The Descript plugin for Claude can add background music and sound effects. Its listing gives three examples that match his wishes: putting music in the intro, lowering it when speaking starts, and adding stock sound effects. He starts from the episode file or from his Descript drive and describes these changes to Claude. Underlord, the AI editor from Descript, makes each edit in a project that he can open afterward and adjust himself.